An operations engineer at a translation agency keeps a spreadsheet of which dependencies will eventually need replacing. The pipeline calls the Claude API with two models, and he has a row for only one of them, reasoning that a name without a date never expires.

```text
claude-haiku-4-5-20251001
claude-sonnet-4-6
```

Both need a row. Every Claude model ID, dated or dateless, has its own distinct deprecation and retirement schedule. The dateless `claude-sonnet-4-6` maps to one fixed Claude Sonnet 4.6 snapshot and does not roll forward to later versions, which ship under new IDs.

He should track each ID separately and avoid inferring one model's dates from another's. The schedule for Claude Haiku 4.5's dated ID is distinct from the one for `claude-sonnet-4-6`, and any ID that the agency adopts later, such as `claude-sonnet-5`, gets its own entry as well.